**How to find the Primary Owner when you need a data export (Claude Team and Enterprise)**

In a Claude Team or Enterprise organization, a data export can be requested only by the Primary Owner. Owners, Admins and Users lack that permission, so the job starts with identifying the right account.

1. **Confirm that the task needs the Primary Owner.** Two requests do: data exports and Primary Ownership transfers. Other data tasks have a wider circle. On Enterprise plans, any Owner, as well as the Primary Owner, can request audit logs or manage data retention controls. Those two permissions are Enterprise-only and are not part of the Team plan.

2. **Open Settings > Account.** This is usually where you can see who the Primary Owner is.

3. **Check whether you are looking at a help contact.** Some organizations set an internal help contact, and Settings > Account then shows that contact instead of the Primary Owner. Ask the contact who the Primary Owner is. Don't assume the contact holds the role, since setting a help contact leaves the Primary Owner unchanged.

4. **Allow for a service account.** The Primary Owner may be a service account with no tie to an individual user, so the answer might not be a colleague's name.

5. **Send the request to that one account.** An organization can have only one Primary Owner, and the seat uses one of the plan's licenses. No second Primary Owner exists to try, and an Owner cannot submit the export request as a substitute.